A usual first-line treatment classed at Level 2 would otherwise be missing from a comparison built from Level 1 competitors. Anthropic's asset-comps skill, in the anthropics/life-sciences repository, handles this with a single row labelled "Usual first treatment", which names any alternative options and doesn't change the drug's level or admit other Level 2 drugs. That row comes right after the subject asset's own row, drawn from `subject_asset` in findings.json, and before the Level 1 rows, where approved drugs lead and the others run latest stage first. This is the row order of the competitive map's Main rivals table.